After a laptop crash, a freelance developer lost the text file where he noted the IDs of bulk jobs sent to Claude for a bird-watching app's species descriptions. Without an ID he cannot check on a job or fetch what it produced.

The Message Batches API can list batches, and the Claude Go SDK wraps this in `ListAutoPaging`, which returns an iterator. `iter.Next()` advances it, and `iter.Current()` gives the batch at the current position, including its `ID`:

```go
iter := client.Messages.Batches.ListAutoPaging(ctx, anthropic.MessageBatchListParams{Limit: anthropic.Int(20)})
for iter.Next() {
    fmt.Println(iter.Current().ID)
}
if err := iter.Err(); err != nil {
    log.Fatal(err)
}
```

With the IDs recovered, he can poll each batch and retrieve its output. Results stay available for 29 days after a batch is created, so that window limits what he can still fetch.